**Q: Before I start disabling things, what does each built-in tool in the Claude Managed Agents toolset actually do?**

The agent toolset in Claude Managed Agents (beta) contains eight built-in tools, which fall into four groups:

- `bash` runs any command, and that includes making requests to hosts the environment allows.
- `write` and `edit` change files in the sandbox.
- `read`, `glob` and `grep` read files in the sandbox.
- `web_fetch` and `web_search` return pages and search results from the web, and they do so through Anthropic's servers.

All eight are enabled by default. Go through the groups against your agent's job: a support agent that writes a draft and consults a help center needs just `read`, `write` and `web_fetch`.